**Okta rejects my `client_credentials` call before I even get to Anthropic. I left the scope off since I didn't think a machine identity needed one. Was that the mistake?**

That omission is enough to cause a rejection: Okta refuses `client_credentials` requests that do not include a granted scope. For Claude API Workload Identity Federation, two pieces of configuration belong on your Okta custom authorization server.

First, make sure at least one scope exists that the service app can request, for example `anthropic.access`. Second, create an access policy with at least one rule that allows your service app to request that scope.

Then include the scope in the token request. In a Python form body, that is the entry `"scope": "anthropic.access"` alongside `"grant_type": "client_credentials"`.